**Q: Old Claude Code, `claude doctor` hangs. How do I find which path is to blame?**

On Claude Code versions before v2.1.214, `claude doctor` and `claude update` hang when one of the shell configuration paths they scan is a directory. List those paths:

```bash
ls -ld ~/.zshrc ~/.bashrc ~/.bash_profile ~/.bash_login ~/.profile ~/.config/fish/config.fish
```

Read the first character of each output line. A `d` identifies that path as a directory, which is what triggers the hang. You can disregard any `No such file or directory` line, since it only says that nothing exists at that path, and a missing file isn't the cause. After finding the directory, move it aside.